**My runner printed an "opted in" message for Anthropic-managed git. Does that mean every session is now covered?**

It confirms only that the runner opted in. A Claude Code self-hosted runner started with the Anthropic git proxy prints this at startup:

```
Registering as opted in to Anthropic-managed git (--use-anthropic-git-proxy)
```

Anthropic then decides separately, for each session on that runner, whether to serve its git. For each session it serves, the runner logs a `[runner:session]` line containing `governed git ACTIVE`, so look for that line per session. A session that Anthropic doesn't serve fails to start. The git proxy requires Claude Code v2.1.267 or later, and self-hosted environments are in public beta on Team and Enterprise plans.